**No `allowedEgressHosts` list: what drawings can reach**

`allowedEgressHosts` is the egress allowlist that normally sets which of six public library and font sites (such as `unpkg.com` and `fonts.gstatic.com`) a drawing can reach in Claude Desktop on third-party (3P) 20.3155.0 or later. A drawing is a chart, diagram, or question form that Claude shows in a conversation. With no list, drawings in tasks and chats reach no site. The exception is a Code session on a device whose only configuration is the local configuration file, where a drawing can reach all six. With `disableNonessentialServices` set to `true`, drawings still work but reach no site.